**After I upload a new version of my skill to the Claude API, the response has both `id` and `skill_id`. Which one do I save if I need to point at this exact version later?**

Save `id`. In the `SkillVersion` object that Create Skill Version (`POST /v1/skills/{skill_id}/versions`) returns, `id` is the unique identifier for that one Skill Version. It has two uses: it addresses the version in paths, and it pins the version in references. The `skill_id` identifies the skill itself, the same value you put in the request path, so it doesn't single out one upload. The `name` field can't do that job either, because every version of a skill must resolve to the same name.